**I want structured output from my main Claude model but free text from a fallback. How do I drop the format for one entry?**

By default the structured outputs format follows the request to the fallback model. Clearing it depends on the server-side fallback beta. On `server-side-fallback-2026-07-01`, make the entry's `output_config` or its `format` `null` (replace the placeholder with a permitted fallback model):

```json
{"model": "FALLBACK_MODEL_ID", "output_config": {"format": null}}
```

On `server-side-fallback-2026-06-01`, give the entry an `output_config` that contains no `format`.

Two cautions apply. A request with a schema may not fall back at all. And when a refusal interrupts a stream, incomplete JSON can appear ahead of the `fallback` block, so take your answer from the last `text` block.